Each semester, Owen revises the grading instructions that his school's tutoring app gives Claude. His Rust release script needs to publish a new edition under the same skill, see which editions exist, and drop one that was published by mistake.

The Anthropic Rust SDK provides `client.beta().skills().versions()`, the beta client for a skill's versions. To publish, Owen calls `create(VersionCreateParams)`, which sends `POST /v1/skills/{skill_id}/versions` and returns `BetaSkillVersion`. `list(VersionListParams)` sends `GET /v1/skills/{skill_id}/versions` and returns `Page<BetaSkillVersion>`. A single version lives at `/v1/skills/{skill_id}/versions/{version}`: `retrieve(VersionRetrieveParams)` reads it with `GET` and returns `BetaSkillVersion`, and `delete(VersionDeleteParams)` sends `DELETE` and returns `BetaDeletedSkillVersion`.

```rust
// params: VersionCreateParams
client.beta().skills().versions().create(params).await

// del: VersionDeleteParams
client.beta().skills().versions().delete(del).await
```